Before each client check-in, a consultant downloads meeting transcripts, reads through them, then opens several other tools to pull related files together. The routine eats her mornings, and she wonders whether she could skip it.

Zoom Agentic Search is pitched at this routine. According to its Claude Marketplace listing, a user can ask questions directly within Claude instead of analyzing raw transcripts or chaining together multiple tools. The reply is a synthesized response, one combined answer, that uses four kinds of context: the latest meeting summaries, work conversations, documents, and connected data sources. For the consultant, the method is to put her question to Claude, for example what the client asked for most recently, and read the combined answer rather than assembling it herself.